A junior engineer named Tomás fills every response from his event handlers with placeholder values, because he assumes the TypeScript Claude Agent SDK wants a complete object each time.

The placeholders can go. A hook's synchronous return type, `SyncHookJSONOutput`, has only optional top-level fields: the booleans `continue` and `suppressOutput`, the strings `stopReason`, `systemMessage`, `terminalSequence` and `reason`, a `decision` of `"approve"` or `"block"`, and `hookSpecificOutput`. An empty object satisfies the type.

One field becomes mandatory once he includes `hookSpecificOutput`. That object is a union, and its required `hookEventName` names the hook event and determines which other fields it can carry.

```typescript
const minimal: SyncHookJSONOutput = {};

const withContext: SyncHookJSONOutput = {
  hookSpecificOutput: {
    hookEventName: "Setup",
    additionalContext: "Dependencies were refreshed.",
  },
};
```

With `"Setup"`, the only other field is `additionalContext`, while `"PreToolUse"` opens fields such as `permissionDecision`.